At a design agency, the administrator limited Claude to a few project folders. A web developer then noticed that when his laptop slept during remote work, Claude sat on a simple file edit for several minutes and finally reported a failure.

That behavior comes from `allowedWorkspaceFolders`, the setting that lists the permitted folders. In a Claude Desktop SSH remote session with this setting in place, file reads, searches and edits need an answer from Claude Desktop. While Claude Desktop is disconnected, such a call waits up to 10 minutes and then fails, unless the Claude Code engine on the host checks the path itself.

The engine can do that check on a Linux or macOS host if Claude Desktop 6.6395.0 or later started it. In other cases, the developer should keep his device awake and connected during file-heavy tasks.